**Worked Example: Captions Fail in a Zoom Video SDK App**

Suppose a developer has built an app with Zoom's Video SDK (software development kit) and its UI Toolkit, finds that captions do not work, and asks how to enable the feature. The licensing reference in the `video-sdk` skill of the Zoom Plugin for Claude, a partner-built plugin in Anthropic's `knowledge-work-plugins` repository, suggests a way through this case.

**Gathering facts.** The reference supplies three questions to ask:

1. Is the account enabled for Video SDK?
2. Which plan/entitlements are enabled for the account?
3. Is the developer using UI Toolkit features that require paid add-ons?

The third question applies directly here. Captions are one of the examples the reference gives of UI Toolkit features needing a paid add-on, alongside recording and phone. The first two questions establish what the account has been set up to use, since entitlements are the capabilities enabled on it.

**Giving the answer.** The developer's request is of the "enable feature" kind. For such requests, the reference says the answer typically has two parts. The developer confirms the account/admin configuration in the Zoom portal or Marketplace, and also confirms that the SDK credentials in use come from the correct account.

**Reading the outcome.** The reference observes that this sort of issue is often a matter of configuration and not a code change. It says "often", so a fault in the code is not ruled out, but the typical answer it gives for this developer concerns account settings and credentials.